**Q: I'm just starting on a Zoom integration with Claude. Does the Zoom plugin have a list of the things that usually trip people up?**

Yes. The Zoom plugin, a partner-built Claude plugin in Anthropic's knowledge-work-plugins GitHub repository, includes a reference titled "Known Limitations & Quirks" under its general skill. The file is `partner-built/zoom-plugin/skills/general/references/known-limitations.md`, and it describes itself as covering "Common gotchas and limitations developers encounter."

Its topics are recording limits, API limits such as rate limiting and the meaning of error code 0, Video SDK Web rendering and headers, SDK signature validity, where the SDKs are downloaded, and platform notes for iOS, Android and Linux. It closes with links to Zoom's developer forum (devforum.zoom.us) and developer support (devsupport.zoom.us).